**Q: Thumbtack in Claude: once I've planned a project, do I have to leave the chat to find someone to hire?**

According to its listing in the Claude marketplace, the Thumbtack plugin is meant to spare you that switch. The listing says users can browse recommendations and connect with the right pro (a local professional for home projects), "making it easier to go from project planning to hiring without leaving the conversation." As Thumbtack describes it, the conversation where you ask about a repair, a maintenance job or an improvement is also the place where you look through recommended pros and connect with one, so planning and hiring happen in a single chat with Claude.